**Just checking my understanding: with host approval on, a chip in the commerce-agents merchant agent can't be the thing that approves a price change, right?**

Right. In the reference merchant agent of Anthropic's anthropics/commerce-agents repository, the prompt states that no chip approves or applies a change when host approval is in force. Host approval is the `require_host_approval` setting, which defaults to `True`. Under it, `apply_change` succeeds only for a change id found in `MerchantSessionState.approved_change_ids`, and only host code writes to that field. The agent's built-in components (`present_metrics`, `present_digest`, `present_change_preview` and `present_suggestions`) present things to the operator, but approval comes from the host's own surface, such as the example portal's `/changes/{change_id}/apply` route.